**Briefing: the Cortellis plugin in the Claude marketplace**

Cortellis is a plugin listed in the Claude marketplace, at `https://claude.com/marketplace/plugins/cortellis`. Its listing describes it in one line: "Cortellis Regulatory Intelligence MCP server by Clarivate for global drug regulatory data and intelligence".

That description answers three questions about the plugin.

- **What kind of thing is it?** It is an MCP server. MCP stands for Model Context Protocol, a standard through which an AI application connects to outside tools and data, and an MCP server is the component that makes those tools or data available.
- **Who is it by?** The server is by Clarivate, and its full name is the Cortellis Regulatory Intelligence MCP server. The marketplace shows it under the shorter title Cortellis.
- **What does it cover?** Its subject is drug regulation. It provides regulatory data and intelligence about drugs, and the listing gives its scope as global.

Two companies appear on the listing in different roles. Clarivate is named as the company behind the server. Anthropic appears in the label "Anthropic verified", which the listing carries. The page also has a "Plugin source" entry with a "View source" link.